**Q: I keep second-guessing myself here. When Claude asks my memory tool handler to add text at line 2, does it go before line 2 or after? And how would it add something at the very top?**

After. The `insert` command of the Claude API memory tool (`memory_20250818`) takes `path` (the file), `insert_line` (the position) and `insert_text` (the new content), and your handler places the text after the line numbered `insert_line`.

```json
{
  "command": "insert",
  "path": "/memories/todo.txt",
  "insert_line": 2,
  "insert_text": "- Review memory tool documentation\n"
}
```

Here the new item lands below line 2 of `/memories/todo.txt`. For the top of the file, Claude sends `insert_line` as `0`. Once your application has made the change, the recommended reply is `"The file {path} has been edited."`